**I've thrown together an eval for my Claude app. What should I check before I pay for a full run?**

Audit it against a health checklist with five areas: task design, harness design (the code that runs the app over the inputs), metrics hygiene, grader design, and whether the eval can detect the change you're testing, such as a model migration or a prompt rewrite.

The checklist has three uses. While you build, each item is a construction requirement that the runner, grader and case set should meet by default. With an eval that already exists, it serves as the verification you run on it. Just before the first full paid pass, which is where you are now, run it once more against what you built.